Kwame's cluster template cuts pods off from `169.254.169.254`, the EC2 instance metadata service. He has held off applying it to the pods that serve Claude Code sign-ins, unsure whether they would lose access to Amazon Bedrock.

For Claude apps gateway on Amazon EKS with IRSA, where an IAM role is tied to the `gateway` Kubernetes service account, the block is safe for credentials. The AWS SDK exchanges a projected service-account token with AWS STS and doesn't use instance metadata. Kwame can therefore block `169.254.169.254` for gateway pods with an egress NetworkPolicy. This holds only with IRSA in place: a pod on an EKS node without IRSA gets its credentials from instance metadata. The arrangement comes from the gateway's AWS example, a working example rather than a supported production deployment.